Tiered auditing is how the case set of an eval (a scored test suite for a Claude API application) gets checked when it may hold hundreds of items. It has three layers. In tier 1, a script examines all cases exhaustively. In tier 2, a reviewer reads a sample closely. In tier 3, each case gets its own model call. The harness, which is the eval's scaffolding, and the grader, which does the scoring, need no such layering, because both are code that can be read from start to finish.